A platform engineer at a retailer runs Claude through her company's cloud provider. Employees now want Claude in their spreadsheets and email, and she is looking for a place to administer those tools given that setup.

Anthropic announced an option on December 16, 2026, in the post "Advancing Claude for Microsoft 365." Customers who run Claude through Amazon Bedrock, Google Cloud Vertex AI, Microsoft Foundry, or their own gateway can manage the Claude add-ins for Microsoft 365 from the Enterprise Admin Console. The add-ins are Claude for Excel, PowerPoint, Word and Outlook. If the retailer reaches Claude by any of those four routes, the engineer can use that console for them. Anthropic marked this as beta in the announcement, a status she should note when planning the work.